Six matters are gathered in one place for an advisor reviewing a household's drift: sleeves outside their bands (band breaches), cash drag, concentrated positions, style drift within an asset class, the reference on file, and any open data-quality items. These six bullets make up the "Flags" list of `drift-analysis.md`, the template that the portfolio-rebalance-review skill uses in Claude for Financial Advisors, a plugin published by Anthropic.